While probing edge cases, a QA engineer wants to send a colleague's MCP tool an input that its schema never mentions, and then a blank value. The MCP Inspector CLI (`mcp-inspector --cli`) has defined rules for both through `--tool-arg`, the `key=value` flag for `--method tools/call`. When the tool's input schema doesn't declare a key, or gives it a union type (more than one allowed type), the CLI tries JSON first: a value that parses is sent parsed, and one that doesn't is sent as plain text. A blank is written `key=`. It goes out as the empty string `""` when the property is a string or is undeclared. For a property typed as something other than a string, `key=` is a usage error.

```bash
mcp-inspector --cli node build/index.js --method tools/call --tool-name mytool \
  --tool-arg extra=hello --tool-arg note=
```